Kenji, a systems administrator at a university lab, is registering an Entra ID application so that researchers can log in to the lab's LLM gateway from Claude Desktop. Out of habit he types `http://localhost` as the return address, then wonders which port number to add.

Claude Desktop gateway single sign-on with Entra ID needs one exact redirect URI. In the application's **Authentication** blade, Kenji selects **Add a platform**, chooses **Mobile and desktop applications**, and adds this under **Custom redirect URIs**:

```text
http://127.0.0.1/callback
```

The host has to be `127.0.0.1`, not `localhost`, and the `/callback` path must be included. No port appears in the URI, because Claude Desktop picks a free port at sign-in. That is why the platform choice matters: Entra allows any local port only on **Mobile and desktop applications**. Okta behaves differently and requires a fixed port in the registered URI.